Picking a Reddit Ads objective that can be measured, and drafting a comparison built around one variable, are handled together by one skill in the Reddit Ads Optimizer – Automations.app plugin for Claude. The marketplace listing words it as "Choose a measurable Reddit Ads objective and draft a one-variable comparison." The read-only skill that does this is named reddit-ads-objectives-experiments.